Before lunch, a genealogy site's developer had a family-tree agent running locally. After lunch its AWS calls stopped authenticating. He pointed `AWS_PROFILE` at another profile in the same terminal, and nothing changed.

That morning he had worked around a credential problem with the SDK client for Claude Managed Agents on Amazon Bedrock (beta) by running this AWS CLI version 2 command:

```bash
eval "$(aws configure export-credentials --profile my-profile --format env)"
```

Two properties of those exported credentials explain his afternoon. They expire, which fits the failure after the break. And within the shell where they were loaded, they take priority over `AWS_PROFILE`, which is why changing that variable had no effect.

Recovery takes two steps: run the export command again, with the name of the profile he wants in place of `my-profile`, and restart the program.